**Argo CD** needs handling at both ends of a Claude Enterprise MCP tunnel domain or ID correction. At the start, turn off automated sync, since it deploys each edit immediately, then record `setup.skip` and set it to `false`. At the finish, in step 5 of revoking the unused credentials, restore `setup.skip` and automated sync. The value you recorded is what `setup.skip` returns to.